The Claude Desktop `.pkg`, the installer package for macOS, has a version requirement when it goes over an existing install: it must be at least as new as the app already on the Mac. macOS leaves a newer app unchanged. An administrator of a third-party (3P) deployment therefore compares the package's version with the installed version before deploying, and holds off while the package is the older of the two.